A controller at one of Marco's accounts wants something to forward to her CFO, who missed every pilot meeting. Marco's old habit was trimming his internal deck, which risked leaving a deal size on a slide. Instead, he can ask Claude, in his sales project where the pilot report is saved, for a one-page design the controller can forward as a PDF.

The request should name the reader, a CFO who wasn't in the meetings, and spell out the content: the outcome as the headline, three results with numbers, the plan with dates and owners, the next step and Marco's contact details. It names the sources to credit at the foot, here the pilot report and his latest email thread. It explicitly leaves out pipeline coverage, deal size, forecast category, discount limits, price and other customers' names, and asks Claude what Marco should confirm before sending.